**Do my API tokens go in `vaults/team.yaml`?**

*Since `ant apply` syncs vaults for Claude Managed Agents, I assumed I list the secrets in the vault file so they deploy with everything else.*

No. A vault file defines only the vault container and never holds a credential. It contains `display_name` and, optionally, metadata:

```yaml
# vaults/team.yaml
display_name: Team vault
```

Running `ant apply vaults/team.yaml` creates or updates that container and records its ID in `claude-lock.json`. Credentials have their own command in Anthropic's `ant` CLI, `ant beta:vaults:credentials create`. Also note that a filename alone never makes a vault: a vault file kept outside the `vaults/` directory needs `type: vault`.